The `wix-stores-conversion-funnel-diagnostics` skill, included in the Claude marketplace plugin WiX Stores Sales & CRO - Automations.app, diagnoses why a Wix Stores store is not converting. It works from two inputs: the store's URL and aggregate funnel data. With those it finds the step that is losing sales, distinguishes tracking issues, and recommends a measured fix.